**`SDKLiveTranscriptionOperationType`**

`SDKLiveTranscriptionOperationType` is a Windows Zoom Meeting SDK enum that labels the operation carried by a live transcription message. As the captions guide in the Zoom plugin (anthropics/knowledge-work-plugins) shows it, the enum has six values. `None` equals 0, `Add` marks new text, `Update` marks updated text, `Delete` marks deleted text, `Complete` marks a finished sentence, and `NotSupported` comes last.

```cpp
enum SDKLiveTranscriptionOperationType {
    SDK_LiveTranscription_OperationType_None = 0,
    SDK_LiveTranscription_OperationType_Add,      // New text added
    SDK_LiveTranscription_OperationType_Update,   // Text updated
    SDK_LiveTranscription_OperationType_Delete,   // Text deleted
    SDK_LiveTranscription_OperationType_Complete, // Sentence complete
    SDK_LiveTranscription_OperationType_NotSupported
};
```